**Q: Can I narrow what Claude saves with the memory tool? I looked for a topic option on the tool definition and found nothing.**

You do this in the prompt. The `tools` entry `{"type": "memory_20250818", "name": "memory"}` is the entire configuration for the Claude API memory tool, which lets Claude keep files under `/memories` across conversations. To steer what goes into those files, write an instruction following this pattern:

```text
Only write down information relevant to <topic> in your memory system.
```

Replace `<topic>` with your subject. A support agent, for instance, could be told: "Only write down information relevant to customer follow-up preferences in your memory system." You don't need to add the basic protocol about checking memory and recording progress, because the API inserts that into the system prompt automatically when the tool is present.